The help-desk bot at a ski-resort operator answers staff questions from a table, and its developer has given every Claude feature a true-or-false column meaning "on our own key." Several rows fit neither value.

Coverage under customer-managed encryption keys (CMEK) on Claude Enterprise has three outcomes, so the column needs three values. Some data, such as chat content, is encrypted with the company's key. Some features turn off or change, such as response ratings. Some data stays encrypted with Anthropic's key, such as users' account data.

The third value should not be presented as "unavailable." Features that store data under Anthropic's key keep working, with the retired standalone Claude Design app as the one exception, and some of them can be turned off in **Settings**. Claude Platform has its own, separate CMEK coverage list.